An application that falls back from Claude Opus 4.6 to Claude Opus 4.5 may see the first model accept a request and the second answer with a 400 error. One cause is a geography field that only Claude 4.6 and later models support. Models older than that are always billed at standard pricing and do not support the field, so the fallback path must drop it. The Claude API parameter in question is `inference_geo`, as in `inference_geo: "us"`.